Different jobs in a video-game dialogue tool run on different Claude models: a quick one for short lines, a larger one for story arcs. The studio customers will soon pay for this usage through their own Claude organizations, so the developer checks each configured model ID.

Linked billing, in beta on the Claude API, bills requests to a customer's organization after the customer approves the developer's OAuth app. It supports these models:

- `claude-fable-5-2`, `claude-fable-5-1`, `claude-fable-5`
- `claude-mythos-5-2`, `claude-mythos-5-1`, `claude-mythos-5`, `claude-mythos-preview`
- `claude-opus-5-6`, `claude-opus-5-5`, `claude-opus-5`, `claude-opus-4-8`, `claude-opus-4-7`, `claude-opus-4-6`, `claude-opus-4-5-20251101`
- `claude-sonnet-5-6`, `claude-sonnet-5-5`, `claude-sonnet-5`, `claude-sonnet-4-6`
- `claude-haiku-5-5`, `claude-haiku-4-5-20251001`

A configuration that uses `claude-haiku-5-5` for short lines and `claude-opus-5-6` for story arcs is fully covered. A job whose model ID is absent from this list should move to a listed model before customers are billed for it.